A single, well-structured message containing all relevant data is the recommended way to supply material for research and analysis in the Claude apps. Anthropic gives this as a best practice for making efficient use of usage limits, which set how many messages you can send and vary by Claude plan. Message length and file attachment size are also among the factors that affect those limits.